Priya leads engineering at a logistics startup. Her team has one agent prototype running on a laptop, and now five product teams each want their own: different tools, different tone, different installed software, all triggered from the company's web app. Copying the prototype five times looks unmanageable.

Claude Managed Agents fits this need. It is a suite of APIs for building and deploying agents at scale, and the work divides into three steps. First, Priya's team defines each agent with its specific tools, persona and capabilities. Second, they configure environments, which are sandboxes with the right packages and network controls. Third, their own application starts sessions, the individual runs in which Claude carries out a task. Each product team gets its own agent definition, and the web app starts sessions whenever work arrives.